**Trying privacy triage before committing to setup**

Someone who wants to see how Anthropic's claude-for-legal Privacy Counsel plugin triages an activity before configuring it can reply "provisional". Triage then uses generic defaults (no playbook, lawyer role, middle risk appetite, US jurisdiction), and each output carries the tag `[PROVISIONAL — configure your profile for tailored output]`. The other route is the 2-minute `/privacy-legal:cold-start-interview`, which builds the practice profile. Both options are presented by the `use-case-triage` skill whenever the plugin's CLAUDE.md config file is absent or still holds `[PLACEHOLDER]`.